**Testing co-browsing locally before going to production**

For local testing over plain HTTP, a developer can use a loopback host; if HTTPS is required during development, a local HTTPS endpoint with a trusted or self-signed certificate works instead. In production the site needs HTTPS. The reason for these arrangements is that the Zoom Cobrowse SDK fails to load on HTTP sites, a problem that the Zoom plugin's `zoom-cobrowse-sdk` skill (anthropics/knowledge-work-plugins) records along with these recommendations.